# Decision guide: taking a Claude Tag bundle off a place in Slack

A Claude Tag bundle grants Claude access in the places it is added to: **Slack** as a whole, a workspace, a channel, or a group of channels matched by name. Choosing where a bundle applies is open to an Owner in the Claude organization and to a Claude Tag admin, with one limit: only an Owner can attach a bundle to channels by name. Removal has two routes at `claude.ai/admin-settings/claude-tag`.

| | From the bundle's page | From the place's page |
| :- | :- | :- |
| Where to start | **Bundles** tab, then **Where it applies** | **Channels** tab, then **Claude's access** |
| Action | Turn off the place's switch, or for a workspace or channel choose **Remove from bundle** in its row menu | Open the bundle's row menu and select **Remove from** followed by the place's name |
| Condition | The bundle applies to that place | The place is a workspace or channel, and the bundle was added to it directly, from either page |
| Finishing step | Select **Save changes** | None, because the bundle comes off at once |

Start from the bundle's page when you are working through the places one bundle covers, and remember that this route ends with **Save changes**. Start from a workspace's or channel's page when you are already looking at that place and the bundle was added there directly.

Check which level supplies the access before picking a route. Bundles stack downward, so removing one from a channel strips only that channel's additions. Anything attached to the channel's workspace or on **Slack** still applies in the channel and has to be removed at that level.